**Where `"ask"` works for a Claude Code PreModelSwitch hook**

`"ask"` is the `permissionDecision` value with which a PreModelSwitch hook (Claude Code v2.1.251 or later, run before a requested model switch) prompts the user to confirm the switch. The prompt can be displayed in only one place: the `/model` command in an interactive session. Everywhere else, Claude Code handles `"ask"` as a refusal. That includes non-interactive mode with the `-p` flag, the Model setting in `/config`, and `set_model` requests.